"If one step never got proved, will the write-up tell me, or will it glide past it?" A number theorist asks this before trusting a machine-written argument enough to build on it.

The `siege` skill of the math-proof Claude Code plugin addresses this in its instructions to the judge, the sub-agent that directs the attempt and writes `proof.md`. The DRAFT BRIEF, used for the first write-up after the rounds end, requires an honest statement of anything that remains a gap. The REFINE BRIEF, used for later revision passes, tells the judge to be honest about what remains a gap. Both briefs give the same principle in the same words: "a clearly-marked gap is worth more than a papered-over one." The finished `proof.md` also has a Status section that says plainly what is and is not proved.